Section 5.1 of the NIH/FDA protocol template in the clinical-trial-protocol skill (Anthropic's anthropics/healthcare repository) supplies a customizable example list of nine inclusion criteria. Among them are a signed and dated informed consent form, stated willingness to comply with all study procedures and availability for the study's duration, ability to take oral medication and adhere to the regimen, and agreement to follow the Lifestyle Considerations in section 5.3. Angle brackets such as `<specify range>` and `<specify condition/disease>` mark where age range, condition and laboratory ranges are filled in.